**Code that runs on the server but not in a browser tab**

A developer has a script that drafts museum audio-guide text with Claude. It works under Node.js, but when he loads the same code in a browser on his own computer to debug it, he cannot get it to run.

The Anthropic TypeScript SDK (`@anthropic-ai/sdk`) ships with browser support disabled, to avoid exposing API credentials. Setting the `dangerouslyAllowBrowser` client option to `true` enables it:

```typescript
const client = new Anthropic({ dangerouslyAllowBrowser: true });
```

That option does not guarantee that requests succeed. Certain organization and workspace settings, zero data retention (ZDR) among them, still block browser requests, and the result is a 401 error. If he sees a 401 after enabling the option, those settings are a possible cause.

For local debugging he should use a short-lived Developer API key scoped to one workspace without production data. The finished product should call the Claude API from his back end.